**Zoom Team Chat `bot_notification`: which payload fields come in, and which ones matter?**

`bot_notification` is the webhook Zoom sends when a user messages a chatbot through a slash command or direct message. In the Team Chat webhook guide of the partner-built Zoom plugin for Claude, its payload carries `accountId`, `toJid`, `robotJid`, `userJid`, `cmd`, `userName`, `channelName` and `timestamp`.

The guide singles out three as key fields:

- `cmd` holds the user's input after the slash command.
- `toJid` tells you where to send the response, which is either a channel or a DM.
- `accountId` is the account identifier.

In the sample payload, `toJid` is `"channel@conference.xmpp.zoom.us"`, `robotJid` is `"bot@xmpp.zoom.us"` and `userJid` is `"user@xmpp.zoom.us"`.